Sessions in Claude Managed Agents (beta) are stateful resources, and that includes sessions that run outcomes, where an agent iterates toward a result graded by a rubric. Their transcripts persist until you delete them. The feature is not eligible for zero data retention (ZDR). One exception applies: self-hosted Managed Agents under Legacy ZDR.